**Ten error values for beta web fetch results**

Ten distinct codes exist for an error result from the Claude API's beta web fetch tool. Among them are two that refer to the URL, `url_too_long` and `url_not_allowed`, along with `invalid_tool_input`. Because seven further values exist, a handler that checks only these three strings does not cover the full set. In the beta Messages reference, the type holding all ten is `BetaWebFetchToolResultErrorCode`.